Up to 4 GB is the memory ceiling for 32-bit Excel, and that figure applies on 64-bit Windows. Because of this cap, 64-bit Office is the recommended choice for large workbooks. The advice holds for anyone using Claude for M365 on such files, as Claude carries out its steps within the Excel app.